Migration from Get Tunnel, the deprecated Admin API endpoint at `/v1/organizations/tunnels/{tunnel_id}`, to `/v1/tunnels` on the Claude API changes two values besides the path. The `anthropic-beta` header moves from `mcp-tunnels-2026-05-19` to `mcp-tunnels-2026-06-22`. The scope moves from `org:manage_tunnels` to `workspace:manage_tunnels`, and on the new endpoint a WIF token carries it. The old header and scope keep working only during the migration window, after which Get Tunnel is removed.